**What happens to reasoning when my router falls back from Claude Fable 5.2 to Claude Opus 5?**

*We sometimes reroute a live conversation to `claude-opus-5` partway through. I figured the earlier thinking travels along with the message history. Does it?*

Not in that direction. Claude Opus 5 can't read thinking blocks produced by Claude Fable 5.2, so the turns after the switch run without that reasoning. You won't see an error: the API removes those blocks before Claude Opus 5 receives them, the request succeeds, and you aren't billed for the dropped blocks.

The reverse move behaves differently. Claude Fable 5.2 reads Claude Opus 5's blocks, so a conversation going from `claude-opus-5` to `claude-fable-5-2` retains its earlier reasoning.